**Events that exit code 2 blocks before they happen**

Exit code 2 from a Claude Code hook blocks the pending action on these events:

| Hook event | Effect of exit 2 |
| :- | :- |
| `PreToolUse` | Blocks the tool call |
| `UserPromptSubmit` | Blocks the prompt |
| `UserPromptExpansion` | Blocks the expansion |
| `PreCompact` | Blocks compaction |
| `PreModelSwitch` | Blocks the model switch and shows stderr to the user |
| `PreSkillShellCommand` | Blocks the command, and the skill loads without its output |